Mateo splits large features into a chain of small branches with Graphite. He asks Claude Code for a review without naming anything and notices that only his top branch was covered.

That is the behavior from Claude Code 2.1.347 onward. With no target, `/code-review` reviews only the current branch of a Graphite or git-town stack. To cover the whole stack, Mateo gives it a target:

```
/code-review origin/main...HEAD plus uncommitted changes
```

The same release changed how findings are marked. Findings about security, or about the repository's `REVIEW.md` file, now carry a label. The "Important" label is gone, because any finding with no label is important. Mateo therefore reads an unlabeled finding as one that matters, not as a minor remark.